**I'm deleting claude.ai projects through the Compliance API and just got my first 429. How long am I supposed to wait before trying again?**

Read `retry-after` in the response and wait at least that many seconds, then repeat the Delete project call. If `retry-after` is 30, for example, wait 30 seconds or longer. Should the next attempt also return 429, back off by lengthening the wait.

This guidance covers Claude Enterprise projects in the new projects experience, and it holds only when the response lacks an `x-should-retry: false` header. With that header present, don't repeat the call. Also keep in mind that a 429 can come after some of the project's sessions were already deleted, and those stay deleted.